Marisol, a caterer, asks an AI model to price a wedding menu and is puzzled when it shows no awareness of the supplier list saved on her laptop. She never pasted the list into the conversation.

Claude Academy's AI Capabilities and Limitations course explains this through a property that it calls Working Memory. An AI model has a fixed-size workspace, the context window, and everything that the model is paying attention to lives inside it. The model can attend to what is in the window, and it cannot attend to anything outside it. Marisol's supplier list was outside the window, so it played no part in the answer. To get pricing that reflects her suppliers, she has to supply the list in the conversation, which puts it inside the context window.